A student contributor reading through a triage workflow understands how likely repeats of a bug report get found, but cannot see how the reporter ever hears about them. He looks for the point where the findings reach GitHub.

That point is step five, the last step of the dedupe command in the anthropics/claude-code repository, kept in `.claude/commands/dedupe.md`. Claude is told to use the comment script to post the duplicates:

```
./scripts/comment-on-duplicates.sh --potential-duplicates <dup1> <dup2> <dup3>
```

The `--potential-duplicates` flag is followed by three placeholders, which matches the command's goal of finding up to 3 likely duplicates. Claude gets this far only if the issue passed the opening eligibility check and some duplicates remained after an agent filtered out false positives. The script is one of the two Bash tools that the command's `allowed-tools` setting names.